`compaction_unavailable` is the `error.details.error_code` on a 529 `overloaded_error` from Claude API on-demand compaction (beta `compact-2026-09-04`). It marks a transient server problem, either while producing a `compaction` block or while reading one you sent back, and the remedy is to retry. Compaction requests and requests carrying a block can also fail with a 400. Most of those include a message saying what to remove or resend, and some add an error code beginning with `compaction_`. Parameter errors, like a field that can't be combined with `compaction`, have only the message.